**My storage was `draining`, I called delete, and got a 400. So nothing happened, right?**

Not necessarily. With the Claude API's beta Delete External Storage endpoint, a 400 on `draining` storage can mean your request kicked off a removal, and once started that removal can't be undone. The error alone doesn't tell you whether that occurred.

To find out, get the storage and read `status.removal_started`. When that field is true, the removal is underway, and you finish it by sending the same request again later:

```
DELETE /v1/organizations/external_storage/{external_storage_id}
```

So treat a 400 on `draining` storage as a prompt to check state, since your first delete may already have committed the storage to removal.